Getting a signed statement and then trading it for an access token is how a self-hosted Claude Managed Agents server authenticates to a model gateway that takes short-lived tokens. Your own HTTP callback produces the statement, typically a JSON Web Token (JWT), and your OAuth token endpoint performs the trade. The `oauth_exchange` settings mirror those steps: describe the callback in `assertion` with `url` and `auth`, and describe the token endpoint in `exchange` with `token_url` and `grant_type`.

```yaml
inference:
  credentials:
    supplier: oauth_exchange
    assertion:
      url: "https://app.example.com/assertion"
      auth: { type: bearer_file, token_file: /etc/callback/token }
    exchange:
      token_url: "https://login.example.com/oauth2/token"
      grant_type: "urn:ietf:params:oauth:grant-type:jwt-bearer"
```